**Consultant's cheat sheet: WorkOS versus Spring Security**

*I set up Sign in with Claude for different clients. Some use WorkOS and some use Spring Security. How does each get told to expect ES256 ID tokens?*

WorkOS does it through a setting. Open the OIDC connection's **Advanced settings** and set **ID token signing algorithm** to ES256. That control belongs to WorkOS and is separate from the setting with the same name in the Claude Console. Spring Security does it through a resolver: for OAuth 2.0 login, configure one that returns ES256 as the expected algorithm, as covered in Spring's Advanced Configuration page (https://docs.spring.io/spring-security/reference/servlet/oauth2/login/advanced.html). Either step makes the service accept ES256 tokens, Anthropic's default for apps in the Sign in with Claude beta.